Runway Agent, Runway's creative agent built on Claude, has been turning a larger share of its video sessions into finished pieces. A finished piece here means multiple shots plus voice, music or an edit. Anthropic's case study on Runway reported that since July, the share of Agent video sessions ending in such a piece was up about 20%. The figure appears alongside the measure Runway values most, namely how much of their work people trust the agent with over time.